**Q: I'd love a history of the shell commands Claude Code ran and the files it touched, and ideally the commands that got turned down too. I have events flowing but can't find that detail.**

Set `OTEL_LOG_TOOL_DETAILS=1`, since this signal depends on it. Then use two OpenTelemetry events: `tool_result` for calls that executed, and `tool_decision` for rejected Bash commands.

The key attribute on both is `tool_parameters`. A second payload, `tool_input`, is available on `tool_result` only, so a query for rejected commands has to read `tool_parameters` from `tool_decision`.

```bash
export CLAUDE_CODE_ENABLE_TELEMETRY=1
export OTEL_LOGS_EXPORTER=otlp
export OTEL_LOG_TOOL_DETAILS=1
```